**Lab notebook: one 3K-token prompt, several Claude models**

*Setup.* An evaluation harness sends the same request to a list of Claude models through the Claude API. Its system prompt is about 3,000 tokens and ends in a `cache_control` breakpoint, the marker that asks prompt caching to store everything rendered up to that point. Nothing in the code changes between runs except the model.

*Prediction.* Caching needs a prefix of a certain length, and that length is set per model, anywhere from 512 to 4096 tokens. A prefix under the threshold raises no error. The request succeeds and reports `cache_creation_input_tokens: 0`.

| Model under test | Minimum prefix | 3K prompt cached? |
|---|---:|---|
| Claude Opus 5 | 512 | yes |
| Opus 4.8 | 1024 | yes |
| Sonnet 4.6 | 1024 | yes |
| Opus 4.6 | 4096 | no, silently |
| Haiku 4.5 | 4096 | no, silently |

*Other candidates for the list.* In the Opus line, Claude Opus 5.6 and Claude Opus 5.5 share the 512 figure, Opus 4.1 and Opus 4 need 1024, Opus 4.7 needs 2048, and Opus 4.5 needs 4096. Version order is therefore a poor guide: the threshold rose after Opus 4.1 before it fell again. Claude Sonnet 5.6, Claude Sonnet 5.5 and Claude Haiku 5.5 start at 512; Claude Sonnet 5, Sonnet 4.5 and Sonnet 4 start at 1024; Haiku 3.5 starts at 2048. Confirm the 512-token values in the prompt caching docs before depending on them.

*Follow-up run.* A 700-token variant of the prompt is below the Opus 4.8 minimum and above the Claude Opus 5 minimum, which is half as large. Changing only the model makes that variant begin creating cache entries.